**Worked example: reconnecting to a Claude Managed Agents session**

A Python worker was following a Claude Managed Agents session when its connection dropped. The agent's events must be picked up again with no gap. The event stream (beta, header `managed-agents-2026-04-01`) carries only new events, so the worker pairs it with the session's event history. Here `client` is the Python SDK client and `session` is the existing session.

```python
with client.beta.sessions.events.stream(session.id) as stream:
    history = client.beta.sessions.events.list(session.id)
    seen_event_ids = {past_event.id for past_event in history}

    for event in stream:
        if event.type == "event_start" or event.type == "event_delta":
            continue
        if event.id in seen_event_ids:
            continue
        seen_event_ids.add(event.id)
        match event.type:
            case "agent.message":
                for block in event.content:
                    if block.type == "text":
                        print(block.text, end="")
            case "session.status_idle":
                break
```

The order has three parts. The stream opens first and buffers events while the rest of the setup runs. The history is listed second, and its IDs seed `seen_event_ids`. The live stream is tailed last.

Suppose an event is emitted after the stream opens but before the history is listed. It can then appear in both places, and the ID check drops the streamed copy. The loop skips `event_start` and `event_delta` types before it touches `event.id`; delta previews aren't enabled on this connection. Every new ID joins the set.

The code as written uses the history only for its IDs. In a session with async tools, the worker has one more job: it must answer the calls in that history that are still waiting for its answer.